**Q: Someone told me cubic draws architecture diagrams on its own when a change affects data flows. True?**

True. cubic, the AI-powered code review platform that uses Claude, has a feature called architecture visualization. When data flows change, Claude automatically generates architecture diagrams, and their purpose is to show reviewers the broader impact of the change. The trigger is the change in data flows. In Anthropic's case study on cubic, co-founder Paul Sanglé-Ferrière described how the diagrams fit into a developer's review: "You just scroll down, read the architecture diagrams and understand what's happening."